**I've always treated MCP cancellation as symmetric, so my server emits `notifications/cancelled` whenever it gives up on something. Is that fine?**

Not under version 2026-07-28 of the Model Context Protocol (MCP) specification. A server has exactly one use for `notifications/cancelled`: tearing down a subscription stream. When the server ends the stream that belongs to a `subscriptions/listen` request, it MUST send `notifications/cancelled` referencing the ID of that `subscriptions/listen` request.

For any other purpose, servers MUST NOT send the notification. So the rule cuts both ways for your code. Remove the cancellations your server emits for ordinary requests, and make sure it does send one each time it shuts down a `subscriptions/listen` stream.